The button next to an approval message in Anthropic's Verification Portal tells you what the approval includes. If you can proceed directly to setting up Enterprise Frontier Safeguards (EFS, beta), the page reads **Approved** and offers **Finish setup**. If your company can't yet reach the EFS terms, it reads **You're approved** and offers **Set up organizations**. In that second case **Contact support** is the route to EFS, though the data retention exemption stays obtainable in Finish setup wherever Legacy zero data retention applies.